**`ResultMessage` (Claude Agent SDK)**

`ResultMessage` marks the end of the agent loop in the Claude Agent SDK for Python and TypeScript. It contains the final text result, token usage, cost and the session ID. Two fields report the outcome: reading `subtype` together with `is_error` shows whether the task succeeded, failed or hit a limit. A few trailing system events may still follow this message, so the stream should be iterated until it finishes.